**`Skill(name)` in `permissions.allow`**

A `Skill(name)` entry in Claude Code's `permissions.allow` list lets the named skill run unattended. Claude Code 2.1.325 (November 13, 2026) changed scheduled tasks and `/loop` so that they ask before running a skill that declares `allowed-tools` or hooks. The entry, with the skill's name in place of `name`, removes that question for the skill:

```
Skill(name)
```